Creating a tracking field through the Zoom Meetings API means sending `POST /tracking_fields` (`trackingfieldCreate`), and `GET /tracking_fields` lists tracking fields (`trackingfieldList`). Work on one field goes through `/tracking_fields/{fieldId}`: `GET` fetches it as `trackingfieldGet`, `PATCH` changes it as `trackingfieldUpdate`, and `DELETE` removes it as `trackingfieldDelete`. That makes five operations, grouped as the Tracking Field tag in `meetings.md`, the Meetings endpoint inventory of the partner-built Zoom plugin in anthropics/knowledge-work-plugins.

```http
PATCH https://api.zoom.us/v2/tracking_fields/{fieldId}
```